**Q: My config has Bedrock's long Haiku 4.5 identifier with the `us.` prefix. Since Claude Platform on AWS is still AWS, can I leave it as is?**

You need to change it. Claude Platform on AWS takes plain model names, so Claude Haiku 4.5 is `claude-haiku-4-5`. The same model is named three ways across the AWS options:

- Claude Platform on AWS: `claude-haiku-4-5`
- Amazon Bedrock `bedrock-mantle`: `anthropic.claude-haiku-4-5`
- Amazon Bedrock `bedrock-runtime`: `anthropic.claude-haiku-4-5-20251001-v1:0`, with a `us.` or `global.` inference profile prefix

Your value comes from `bedrock-runtime`. For this model, the new ID has no inference profile prefix, no `anthropic.` prefix, and no date or version suffix. Teams migrating from `bedrock-mantle` must update their model IDs too, which for Haiku 4.5 means removing `anthropic.` from the front.